An empty reply or a badly formed one is a failure to plan for whenever subtasks are delegated to worker LLMs by a central planning LLM. Anyone building this kind of system needs a check on what each worker returns. The Claude Cookbook recipe published on December 19, 2024 lists these responses among the failure modes of the orchestrator-workers pattern, and its Python example deals with them through validation, which detects a failed worker and handles the failure.